**`ZOOM_TOOL`: the Claude Cookbook zoom tool definition**

`ZOOM_TOOL` is a `ToolParam` from the `anthropic` Python SDK that defines a tool named `"zoom"` for the Claude API. Its `input_schema` requires four integers, all in pixels with the origin at the image's top-left corner: `x1` for the left edge, `y1` for the top, `x2` for the right and `y2` for the bottom. `x2` must exceed `x1`, and `y2` must exceed `y1`. This excerpt shows the required properties and leaves out the optional `image_index`.

```python
from anthropic.types import ToolParam

ZOOM_TOOL: ToolParam = {
    "name": "zoom",
    "description": (
        "Zoom into a rectangular region of an image. Returns the region cropped "
        "from the full-resolution original and magnified, so that small details "
        "become legible."
    ),
    "input_schema": {
        "type": "object",
        "properties": {
            "x1": {
                "type": "integer",
                "description": "Left edge of the region, in pixels (the origin is the image's top-left corner)",
            },
            "y1": {
                "type": "integer",
                "description": "Top edge of the region, in pixels",
            },
            "x2": {
                "type": "integer",
                "description": "Right edge of the region, in pixels (must be greater than x1)",
            },
            "y2": {
                "type": "integer",
                "description": "Bottom edge of the region, in pixels (must be greater than y1)",
            },
        },
        "required": ["x1", "y1", "x2", "y2"],
    },
}
```